# Briefing: how pull requests are reviewed in anthropic-sdk-rust

The Anthropic SDK for Rust lives in Anthropic's GitHub repository anthropics/anthropic-sdk-rust, and a file there named REVIEW.md holds the instructions for reviewing its code. The instructions come as two kinds of list: findings to report as "Important", as well as functional bugs, and things to leave unreported.

**Who writes the file.** A generator produces most of REVIEW.md. The part headed "This repository's own rules" holds the rules for reviewing the repository's hand-written code, and a change anywhere else in the file belongs in the generator.

**What a pull request (PR) answers for.** These findings are Important:

- The PR violates the repository's `CLAUDE.md`. The reviewer has to quote the rule.
- It adds a public name, parameter or option that the PR description does not list.
- It changes behavior in a way that still applies when the PR's feature is switched off.
- It changes behavior without a test that fails before the change and passes after it.
- It fixes one copy of logic that exists more than once.

**What stays out of a review.** Reviewers do not report a missing runtime check of an API response, a missing runtime type check of input that the caller's types cover, or missing client-side validation, and they do not suggest adding one as an idiom or for robustness. Two cases are exempt from that silence. The first is a value that decides a security or permission question. The second is a read into an error body that may not be an object, where the read would otherwise throw, though the fields it reads still pass through as-is. REVIEW.md also excludes whatever an application can do to its own process, credentials or telemetry.